**Total beginner here. I keep hearing about Claude Cowork, but what is it, and do I have to spell out every step for it?**

Claude Cowork is where you hand Claude real work, and you don't need to list the steps. Anthropic puts the division of labor this way: "You define the goal. Claude figures out how to get there." Claude works in the files and tools that you choose and completes multi-step tasks from start to finish. One example Anthropic gives is pointing Claude at a folder of regional exports and budget files and coming back to a spreadsheet with variances flagged. Cowork runs on desktop, web and mobile.